An engineering manager wants a chart of how much code each model writes for his team, next to what each model costs. He has been asking developers to note in a chat channel which model they used, and the notes are incomplete.

Claude Code's OpenTelemetry metrics already carry this information. The `model` attribute is present on three metrics: `claude_code.token.usage` for tokens, `claude_code.cost.usage` for approximate spend, and `claude_code.lines_of_code.count` for code additions and removals. Grouping each of those by `model` in his monitoring backend produces the per-model chart without manual notes.

He can also slice further. Every Claude Code metric can be segmented by the standard attributes, the common set of labels that Claude Code attaches to its telemetry, so any chart can be narrowed by those labels as well. Commit counts are not among the three metrics listed with `model`, so a per-model commit view can only be approximated.